Marathon coaches use an app in which Claude runs code on training logs. The developer continues an interrupted turn once, but heavy analyses get interrupted again, and an unbounded loop seems unwise.

When server tools reach the Claude Messages API's iteration limit (default 10), `stop_reason` is `pause_turn`. A capped Python loop handles repeated pauses and carries the container ID forward so files survive:

```python
def handle_server_tool_conversation(client, user_query, tools, max_requests=5):
    messages = [{"role": "user", "content": user_query}]
    container_id = None
    for _ in range(max_requests):
        response = client.messages.create(
            model="claude-opus-5-6",
            max_tokens=4096,
            messages=messages,
            tools=tools,
            container=container_id,
        )
        if response.stop_reason != "pause_turn":
            return response
        messages.append({"role": "assistant", "content": response.content})
        if response.container:
            container_id = response.container.id
    return response
```

If the turn is still paused after five requests, the function returns the last response. Either way, the returned response holds only the final part of the turn. With Resumable Messages (beta) enabled, continuation uses the resumption token instead.